**Q: I've built plenty of these by hand. What goes into the pro forma earnings bridge in the merger-model skill, and over what horizon?**

The merger-model skill in Anthropic's anthropics/financial-services repository calculates pro forma earnings per share (EPS) year by year for Years 1 to 3. Pro forma net income is built from acquirer net income, target net income and four after-tax adjustments: synergies, foregone interest on cash, new debt interest and intangible amortization. Below that, the table shows pro forma shares, pro forma EPS and the accretion/(dilution) percentage. Its three columns are Standalone, Pro Forma and Accretion/(Dilution), so the combined result is read against the standalone case.